A CIO or IT modernization leader at a U.S. public sector organization may want to know where a modernization effort should begin, how the team stays in control, and how the work can be done securely. Those three questions, along with an update on what is new from Claude for the public sector, make up the agenda of Anthropic's webinar "Best Practices for Government: IT Modernization with Claude," which can be watched on demand.